An order-processing agent that runs tools based on Claude API output must know when a reply is unusable. One such case arises when the output never conformed to the developer's schema. The right handling is to throw the output away and leave every tool unexecuted.

```python
if response.stop_reason == "schema_enforcement_failed":
    print("Output never matched the schema; nothing was executed.")
```

As the Python check shows, the response flags this outcome by setting its `stop_reason` field to `schema_enforcement_failed`.